Graciela maintains a tutoring agent on Amazon Bedrock. Sometimes her backend edits the agent's notes directly, and sometimes the agent updates them itself. She has been keeping a spreadsheet of her own edits because she suspects only one kind of change is tracked.

Memory stores in the Claude API on Amazon Bedrock, a beta feature, track both. Each change to a memory adds one memory version, regardless of whether the change arrived through the API or through a memory tool. A memory version, the `BetaManagedAgentsBedrockMemoryVersion` object, is one entry in the memory's history, and it records that single change along with who made it.

If Graciela's backend edits a memory once through the API and a memory tool then changes it twice, the history gains three versions. Each can be targeted individually with the Redact a Memory Version endpoint by its `memver_...` ID.